A Business Associate Agreement (BAA), the agreement Anthropic uses for healthcare compliance, extends to Claude Code once a customer has executed it with Anthropic, but only in two configurations. One is the HIPAA configuration. The other is Claude Code with Zero Data Retention (ZDR) enabled for the relevant organization. Which route is open depends on what is available for the organization, and ZDR isn't available for all organizations.